**Q: My understanding is that alts-brief doesn't stop to ask permission before it starts pulling data. Have I got that right, and where does it ask me for approval?**

You have it right. Once the client and the grain (the entity level you named, such as a household, IRA or trust) are known, the alts-brief skill in Claude for Financial Advisors tells Claude to narrate what it is doing and proceed, and not to ask "should I start?". The skill's approval gates sit elsewhere: one is the format conversion at the end, and the other is the /compliance recommendation. Permission to begin is not among them.